A deputy general counsel has been asked to make the company's AI reviews more cautious and to loop in a new senior reviewer. Before agreeing, he wants to know what each move would do to daily output.

The `/ai-governance-legal:customize` skill in Anthropic's anthropics/claude-for-legal repository tells Claude to explain downstream effects before saving a change, and it gives examples for both. Moving risk posture from middle to conservative is explained as: "I'll flag more use cases as conditional rather than approved, surface more AIA follow-ups, and recommend more conservative vendor AI redlines." AIA stands for AI impact assessment.

Adding an escalation contact reaches every skill that routes escalations: `/use-case-triage`, `/vendor-ai-review` and `/reg-gap-analysis` include that person on the relevant risk bands. He makes the two edits in sequence and confirms each.